**`PostToolUse` hook (Claude Agent SDK)**

`PostToolUse` is one of the hook events in the Claude Agent SDK, where hooks are callbacks that fire at set points in the agent loop. It fires after a tool returns. Developers commonly use it to audit tool outputs or to trigger side effects. Its counterpart, `PreToolUse`, fires before execution and is the event used for blocking a call. `PostToolUse` is supported in the Python SDK and the TypeScript SDK alike.